Developers and marketers who would rather describe a content change in natural language than click through admin screens have an option in the Claude marketplace on claude.com. Four kinds of work are named there: modeling content, authoring pages, publishing updates and managing media. An AI assistant does this work through authenticated access to the user's own Agility instances, and the MCP server that provides that access is the Agility CMS connector.